Trying this setting in one workspace and rolling it back later isn't possible: it applies to the whole organization, and it's permanent after an administrator enables it. Nor does the organization for Claude Models on Google Cloud (Anthropic managed) inherit it from another Anthropic organization that your company has. Review which features are eligible and what falls outside its coverage first, using the feature eligibility table and the HIPAA Implementation Guide. The setting with these properties is HIPAA readiness.